**Q: Does the Claude Cookbook's Slack data analyst bot echo every agent message into the thread? That sounds noisy.**

No. Its Python function `relay_stream`, which bridges the Claude Managed Agents event stream (beta) and Slack, posts sparingly. It stores only the latest non-empty text block from `agent.message` events, which becomes the final summary. The first `agent.tool_use` event triggers a single "Running analysis..." update. The relevant branches are:

```python
summary = ""
posted_progress = False
for ev in client.beta.sessions.events.stream(session_id):
    t = ev.type
    if t == "agent.message":
        for b in ev.content:
            if b.type == "text" and b.text.strip():
                summary = b.text
    elif t == "agent.tool_use" and not posted_progress:
        app.client.chat_postMessage(
            channel=channel, thread_ts=thread_ts, text="Running analysis..."
        )
        posted_progress = True
    elif t == "session.status_idle":
        break
```

After `session.status_idle` ends the loop, the function posts the summary and uploads the files the agent wrote.